# How to Fetch, Cache and Send a Zoom Chatbot or S2S Access Token

These steps follow the `getToken` JavaScript example in the oauth skill of the partner-built Zoom plugin, found in Anthropic's knowledge-work-plugins repository. They apply to Zoom's S2S OAuth and Chatbot flows, and `client` is a Redis client created with `redis.createClient()`.

**1. Look in the cache first.** The function begins by reading the key `zoom_access_token`:

```javascript
let token = await client.get('zoom_access_token');
```

If a token comes back, the function returns it and makes no token request.

**2. Request a token only on a miss.** When nothing is cached, POST to Zoom's token endpoint and read two fields from the response. The example elides the request arguments as `...`:

```javascript
const response = await axios.post('https://zoom.us/oauth/token', ...);
const { access_token, expires_in } = response.data;
```

**3. Cache it with a 10-second buffer.** Subtract 10 from `expires_in` so that the cached entry ends 10 seconds ahead of the token's actual expiration. The skill uses this buffer to prevent race conditions:

```javascript
await client.setex('zoom_access_token', expires_in - 10, access_token);
```

**4. Send it with API requests.** The access token is what authenticates calls to the API. Place it in the header `Authorization: Bearer {access_token}`.

Two properties of the token shape this procedure. According to the skill, a Zoom access token lasts 1 hour in all OAuth flows, so the cached value is replaced about once an hour. The token is also an opaque string, not a JWT, and the example takes the cache lifetime from the `expires_in` field of the response.